**Why a query string can be missing from an Anthropic SDK span**

Two situations leave an Anthropic SDK request span without a recorded query string. One is a request with no query parameters that its endpoint defines, since parameters outside that set are never included. The other arises in metadata-only mode, where a query containing a sensitive parameter like `email` causes the whole attribute to be left out. Otherwise the OpenTelemetry span shows the endpoint-defined parameters in `url.query`.